**Waiting too long for a used-car comparison**

Shoppers on a used-car site ask for the best deal among a dozen listings, and they watch a spinner while the assistant fetches each vehicle's history one at a time. The history lookups are quick; the pauses come from the model generating a new turn between them.

Programmatic tool calling removes those pauses. Claude, for example Claude Sonnet 5.6 on the Claude API, writes one script that calls the history tool for all twelve cars inside a code execution container (tool version `code_execution_20260120` or later). Latency drops because the model is not re-sampled between the tool calls made inside one code execution.

The feature carries a small fixed overhead for container startup and script generation, so a few calls with small responses, especially on a conversation's first turn, may not come out ahead.